The entity-compliance skill, part of Anthropic's corporate-legal plugin, gives a simple reason for existing: every entity in every state has its own schedule for annual reports, franchise taxes, Statements of Information and biennial filings, and its own consequences for missing a deadline. The skill describes itself as lightweight by design. It keeps a single YAML tracker file that the user owns, that Claude updates on command, and that the user exports when it needs to be shared.